**Zero data retention (ZDR) stops short of the MCP connector**

Zero data retention (ZDR) arrangements leave out the MCP connector, the beta feature that connects Messages API requests to remote Model Context Protocol (MCP) servers. Data exchanged with those servers is retained under Anthropic's standard data retention policy instead. That exchanged data includes the tool definitions that a server provides and the execution results that its tools return.